**Q: Chat can already use my connected tools and I can upload files to it. What does Cowork do mechanically that Chat doesn't?**

The difference lies in who connects the steps. Chat in Claude runs turn-by-turn and is purpose-built for bounded exchanges and quick thinking. It can pull from your tools, but you stitch the steps together yourself. Claude Cowork, another mode of the Claude desktop app, sustains a whole piece of work: it draws on many tools at once, runs through multi-step plans and returns the finished output. Uploading files to Chat can't fully close that gap.